**Configured credentials and runtime values in the Zoom plugin's OAuth reference**

The Zoom plugin is a Claude plugin for planning, building and debugging Zoom integrations. It sits in the partner-built directory of Anthropic's knowledge-work-plugins repository on GitHub. Its OAuth skill includes a reference file, `skills/oauth/references/environment-variables.md`, that sorts the variables of a Zoom OAuth integration into two groups.

The first group is the set of standard `.env` keys, meaning settings written into a project's environment file. There are four of them: `ZOOM_CLIENT_ID`, `ZOOM_CLIENT_SECRET`, `ZOOM_REDIRECT_URI` and `ZOOM_ACCOUNT_ID`. Two of these carry a plain "Yes" in the reference's Required column. `ZOOM_CLIENT_ID` holds the OAuth client identity, and `ZOOM_CLIENT_SECRET` holds the OAuth client secret. A developer finds both in the same place, by following Zoom Marketplace -> OAuth app -> App Credentials. The other two keys are needed only for particular kinds of OAuth.

The second group consists of three runtime-only values: `ZOOM_AUTH_CODE`, `ZOOM_ACCESS_TOKEN` and `ZOOM_REFRESH_TOKEN`. The plugin's reference does not list them among the standard `.env` keys. Its instruction for them reads: "Generate these at runtime and keep in secure storage."

The two groups differ in where their values come from. Each of the four standard keys has a location in Zoom Marketplace where its value can be looked up ahead of time. The authorization code, the access token and the refresh token have no such location in the reference, because they are produced while the integration runs.